Suppose a team on Claude Platform wants the capability of a frontier model in its application without paying the frontier rate on every token. The team can add a lower-cost model and split the work so that the bulk of the tokens is charged at that model's lower rate, leaving only the remainder at the higher one. A design that pairs the two models for this billing effect is known as a multimodel strategy, and lowering spend is its purpose.